**Q: How many products should the shopping agent in `anthropics/commerce-agents` show, in what order, and what goes in `reason`?**

Anthropic's `search-discovery` skill tells the shopping agent to show three to six options in `present_products`, which is where the shortlist is displayed to the customer. The option the agent recommends goes first.

Each pick carries a `reason`, and the skill keeps it short: one clause naming the customer's own constraint that the pick meets. A customer who stated a budget or an intended use should see that constraint reflected in the clause.

Comparisons between options go elsewhere. When the options differ in a way that matters, the skill has the agent name that trade-off in its reply text.